`ack`, `stop` and `heartbeat` on `client.beta().environments().work()` act on one self-hosted work item in the beta part of the Anthropic Rust SDK. Each sends a `POST` to a path under that item's `work_id`. When awaited, `ack` and `stop` return `BetaSelfHostedWork`, whereas `heartbeat` returns its own type, `BetaSelfHostedWorkHeartbeatResponse`.

```text
ack(WorkAckParams)              POST /v1/environments/{environment_id}/work/{work_id}/ack
stop(WorkStopParams)            POST /v1/environments/{environment_id}/work/{work_id}/stop
heartbeat(WorkHeartbeatParams)  POST /v1/environments/{environment_id}/work/{work_id}/heartbeat
```